**Recording access versus governing access: Access Transparency in context**

A system that deals with human access to data can decide who gets in, or it can write down who came in. Access Transparency, a Claude Platform feature for eligible organizations, does only the second job. When an Anthropic employee views covered content, meaning prompts and responses sent through the Claude Messages API or Claude Code sessions on covered surfaces, an `anthropic_access` activity is written to the organization's Compliance API Activity Feed. The feature neither opens nor closes any path to the content, so Anthropic can reach exactly the same data after enablement as before.

The governing rules live elsewhere. The organization's agreement with Anthropic and the Usage Policies (https://www.anthropic.com/legal/aup) define the purposes for which personnel may look at content, and those purposes are identical whether the feature is on or off.

The record also has a defined subject: people. Anthropic's classifiers and other automated safety systems keep processing content during normal operation, and that work produces no `anthropic_access` activity. A feed with nothing in it supports one conclusion, that no human at Anthropic has viewed the covered content. It does not show that software left the content unprocessed.

A record is useful only if it stays intact, which is the role of the transparency log (beta). Each event recorded after an organization's log is created is also committed to that log, which is signed and accepts only appends. The organization checks the log's inclusion and consistency proofs on infrastructure that it runs itself, and so can confirm that its events have not been altered without relying on Anthropic's serving systems.